**What was the opening text there to achieve?**

Code that used to write the first words of Claude's reply did so for a reason, and that reason selects the replacement. If an opening brace was meant to yield schema-shaped JSON, structured outputs now do the job. A table header that steered the layout becomes a format description in the system prompt. An opener that merely cut the introduction becomes a system prompt request to answer directly. In each case the Messages API request finishes with a `user` message and no longer with a prefill, the developer-written final `assistant` message. Verify prompt-steered replies in code, because an instruction isn't a guarantee.